**Delisted after we started serving them. Same answer on every Claude model?**

*Experienced platform dev here. A customer qualified when we began sending their traffic with zero data retention (ZDR), and Anthropic's newest eligibility list omits them.*

The general rule is that eligibility is settled when you first serve an end customer with ZDR. If they were eligible then, they remain eligible after coming off the list, unless Anthropic tells you otherwise.

Claude Opus 5.6 has its own reference point. For that model, the end customer must be eligible the first time you serve them with ZDR on or after February 1, 2027. So qualifying at an earlier first serve doesn't settle it for Claude Opus 5.6: what matters is whether they're eligible at that first ZDR serve on or after the date.